Which key should go into the job? Dana, an IT engineer at a Claude Enterprise organization, is setting up a nightly task that reads details of one plugin marketplace, and she has several credentials to choose from.

The call she needs is Get Plugin Marketplace in the Claude API, `GET /v1/organizations/plugin_marketplaces/{marketplace_id}`, part of the Plugins API for Claude Enterprise organizations. A scope is the permission attached to a key, and this endpoint accepts three combinations:

- an Admin API key with the `read:plugins` scope
- an Admin API key with the `read:org_audit` scope
- a Compliance Access Key with the `read:compliance_org_data` scope

The third option carries a condition: `read:compliance_org_data` is accepted only while the Compliance API is enabled. If Dana picks the Compliance Access Key, her job depends on that API staying on.